**Configuring `compact_20260112` with a custom prompt**

`compact_20260112` is the Claude API context edit for compaction, which swaps older conversation for a summary. It is listed under `edits` in `context_management`, with a `trigger` that sets the input-token threshold and `instructions` that replace the default summarization prompt. This Python configuration for a research agent fires at 150,000 input tokens:

```python
context_management={
    "edits": [{
        "type": "compact_20260112",
        "trigger": {"type": "input_tokens", "value": 150_000},
        "instructions": (
            "Summarize this research agent transcript. Preserve every "
            "quantitative lifespan figure and effect size with its "
            "source organism, and note which documents have been read "
            "and which remain. Wrap the summary in <summary></summary>."
        ),
    }]
}
```